A developer investigating retries may want one log line per attempt rather than only the final Claude response. With the beta client-side fallback middleware, which resends refusals to listed models, the way to get that is through registration order. Write the logger as an SDK middleware and register it after the fallback middleware, a position from which it observes all requests.